The Email Campaigns - Automations.app plugin on the Claude marketplace goes beyond drafting Poptin emails. Its listing states that the plugin's skills also check sender readiness, personalize safely, send a test, and schedule a campaign with explicit approval. The same listing adds three more areas: comparing campaign analytics, designing A/B tests, and using Poptin's documented REST API.